**The `N: ` prefix on each line of a viewed file**

The line-number prefix is a format that an application can apply to file text before returning it for a `view` command from Claude's text editor tool (`str_replace_based_edit_tool`, Claude Messages API). Every line starts with its number and a colon, and `\n` joins the lines into one `content` string:

```text
18:     primes = []\n19:     for num in range(2, limit + 1)\n20:         if is_prime(num):
```

The prefix is not required. It is essential, however, for successful use of `view_range`, which selects a section to read, and `insert_line`, which sets the position of new text.